Yuki, new to Claude Code, opens a dialog by accident and hesitates. Her habit for backing out of anything in a terminal is to hit Ctrl+C a couple of times, but she worries about quitting the whole program in the middle of a long conversation.

In most Claude Code dialogs, pressing `Ctrl+C` twice, or `Ctrl+D` twice, closes the dialog instead of exiting Claude Code. Because this holds for most dialogs and not all, she should pause after the first press: a hint appears that says whether the second press closes the dialog or exits.

She also considered moving these keys elsewhere in `~/.claude/keybindings.json`, the file that customizes Claude Code's shortcuts. That isn't possible, since `Ctrl+C` and `Ctrl+D` are both reserved and can't be rebound.